**Is the Claude Enterprise plan you buy online a cut-down version of the one Sales offers?**

*I assumed the online checkout gets you some "lite" tier, and the real product only comes through a salesperson.*

No, it's the same product. Anthropic offers the Claude Enterprise plan two ways: self-serve, which you purchase online without sales involvement, and sales-assisted, which you arrange with the Sales team. Both include the same features, and both charge the same price per seat. What changes is how you purchase, pay for and manage the plan. For example, self-serve has a 20-seat minimum and uses credits bought upfront for usage, while sales-assisted starts at 50 seats and bills usage monthly in arrears.